**Q: What's the price of never compacting at all? Roughly double, or worse?**

Worse, in Anthropic's October 21, 2026 measurement on Claude Haiku 5.5. Compaction summarizes a Messages API conversation when its prompt reaches a token trigger, and going without it was the costliest of four settings tried on 45-request sessions with prompt caching on.

No compaction came to $0.729 USD per session at list prices. The default 150,000-token trigger cost $0.272 USD, a 90,000 trigger $0.082 USD, and the lowest allowed trigger, 50,000, cost $0.075 USD.

One caveat matters before you borrow these numbers: the conversations were filler text with one-word replies, so the summaries were short, only 184 to 640 output tokens each.